**`BetaToolRunner.done()` when a run fails**

`BetaToolRunner.done()`, in the Anthropic TypeScript SDK's beta tool runner, returns a promise for the final message, and that promise rejects if the run fails. Leaving the loop over a stream that has failed counts as such a failure. The runner can be iterated again after the rejection, and a later `done()` call returns the promise for that next run.

```ts
try {
  for await (const message of runner) {
    console.log('Message:', message);
  }
  const finalMessage = await runner.done();
} catch (error) {
  console.error(error);
}
```